**What am I allowed to put in the hosts box when connecting a Google Cloud identity to Claude Tag? Any Google domain?**

Not any domain. The **Allowed Google hosts** field lists the hosts Claude needs to call, for example `storage.googleapis.com` for Cloud Storage. Every entry must be one of these:

* `googleapis.com` itself
* a subdomain of `googleapis.com`
* a subdomain of `clients6.google.com`

Consider one thing before you choose: Google API hosts serve every Google Cloud project. Allowing a host therefore doesn't confine Claude to your own project. By default, Claude can reach a resource in any project that grants the identity access, including a project outside your Google Cloud organization. An optional Principal Access Boundary policy in Google Cloud limits that reach.